**Indentation, newlines and tables for claude-for-legal contributors**

Two spaces is the indent for JSON, including the `.mcp.json` files that list a plugin's MCP servers. Lines should carry no whitespace at their end, and each text file should close with a newline. A Markdown table may leave its pipes unaligned so long as every row keeps the same number of columns. These are the formatting rules of Anthropic's `claude-for-legal` repository.